Raw log search in Datadog can be expressed either as query parameters or as a JSON body. The parameter form, using names like `filter[query]` and `page[cursor]`, belongs to `GET /api/v2/logs/events`. The body form puts `query`, `from`, `to` and `indexes` inside `filter`, adds a `sort` such as `-timestamp`, and pages with `limit` and `cursor` under `page`; it goes to `POST /api/v2/logs/events/search`. Retention and filters for each log index are listed by `GET /api/v1/logs/config/indexes`. The datadog-api skill in Anthropic's claude-tag-plugins repository documents all three endpoints.